**Q: New to the Anthropic C# SDK here. My project already references the `Anthropic` package, but an older version, below 13. Can I add Anthropic.Mcp 1.0.0 next to it and leave the rest alone?**

No. Starting with version 1.0.0, released on 2026-10-21, the Anthropic.Mcp package required the `Anthropic` package at version 13.0.0 or later. A reference below 13.0.0 doesn't meet that minimum, so raise `Anthropic` to at least 13.0.0 when you bring in Anthropic.Mcp 1.0.0.

This requirement was marked as a breaking change in the 1.0.0 release. It is a lower bound rather than an exact pin: the stated condition was 13.0.0 "or later". Both packages belong to the Anthropic C# SDK.